`purge_confirmed` is an optional, nullable boolean on the Compliance API activity `claude_insights_report_deleted`. It says whether the deleted Smart Report was also removed from the organization's report list. A false value means the document is gone but the list entry was not removed, for example because the report was unarchived at the same time, so it may keep appearing until a later delete succeeds. Events recorded before the field existed leave it unset.

```json
{
  "type": "claude_insights_report_deleted",
  "report_id": "insr_01HX...",
  "purge_confirmed": false
}
```